**400 error after turning thinking off on the Claude Messages API. The model supports my `thinking.type` value. What else could it be?**

Check whether the request also uses a feature that conflicts with thinking off. Two of them return a 400 error when thinking, Claude's reasoning before an answer, is turned off:

- thinking block clearing
- the `block_binding` field of preserved thinking

Either one is enough to cause the failure, so look for both. Remove the conflicting setting from the request, or leave thinking on if you depend on it. Also note that once `thinking.type` is `disabled` or `between_tools`, the `thinking` object takes no other field.